November 16 was the date Anthropic gave for switching existing Claude Enterprise organizations, by default, to a single experience for chat and Cowork. An admin could opt out for now by choosing "Keep disabled." Both the date and the option appeared in the Claude changelog entry announcing general availability of the feature they apply to, Unified Claude.